**Does the Granola plugin for Claude have anything for switching workspaces or signing out?**

It has both. The Granola listing in the Claude Marketplace shows four account-related tools: `get_account_info`, `give_feedback`, `sign_out` and `switch_workspace`. Their names indicate retrieving account information, sending feedback, signing out and changing workspace. For your question, `switch_workspace` and `sign_out` are the relevant pair. These four appear in the same tool list as the plugin's search, folder and note-editing tools, and the listing names them without giving parameters or describing their behavior in detail.